Roughly 40-50% of the page in a sales briefing goes to explaining what the prospect does and what its leadership is focused on, under the layout guidance in the S&P Global plugin's tear-sheet skill. The financial table is secondary by design and is to stay small and clean. In the Sales / Business Development template's formatting notes, the parts given that share are Company Overview and Strategic Priorities, and the table is the Financial Snapshot.